**Recurring Claude Code job: schedule it somewhere, or run it in our own pipeline? What are the options called?**

The two options are routines and headless mode. A routine is a scheduled prompt that runs on Anthropic infrastructure, so it fits when you want Claude Code to repeat a task on a schedule there. Headless mode is the choice when the job needs to run in your own pipeline. The deciding question is therefore whether the work depends on your pipeline. Both approaches are taught in Claude Code in Action, the Claude Academy course, as ways to automate repeat work.